**Q: My manager wants a quick summary of the effort to move Enterprise Frontier Safeguards onto a different S3 bucket we own. Is it a big project?**

It comes down to two steps. Enterprise Frontier Safeguards (EFS), which is in beta on Claude Platform, treats a bucket change this way: first you create the new Amazon S3 bucket and connect it, and then you go through each workspace that's still on the old bucket, select the new one, and save. Add one prerequisite if you run on Claude Platform on AWS: ask your Anthropic account team before you change the bucket. Plan to keep the old bucket, and Anthropic's access to it, after the switch, since the move doesn't take effect right away.